# Anatomy of a tool in the TypeScript MCP SDK

A tool, in the Model Context Protocol (MCP), is a function that an LLM can call. With the TypeScript MCP SDK, a server gains a tool through `server.registerTool`, which takes three arguments: the tool's name, a configuration object and a handler function. An example weather server registers its forecast tool this way:

```typescript
server.registerTool(
  "get_forecast",
  {
    title: "Get Weather Forecast",
    annotations: weatherToolAnnotations,
    description: "Get weather forecast for a location.",
    inputSchema: z.object({
      latitude: z.number().min(-90).max(90).describe("Latitude of the location"),
      longitude: z.number().min(-180).max(180).describe("Longitude of the location"),
    }),
    outputSchema: forecastOutputSchema,
  },
  async ({ latitude, longitude }) => {
    // ...fetch the data, then build `forecast` and `text`
    return { content: [{ type: "text", text }], structuredContent: forecast };
  },
);
```

Here `weatherToolAnnotations` is an object of hints for hosts, and `forecastOutputSchema` describes the shape of the data that comes back.

**What goes in.** The limits written in `inputSchema` do two jobs. Clients see `.min(-90)` and `.max(180)` as part of the tool's schema, and the SDK enforces them: a call with a latitude of 120 is rejected before the handler starts.

**What comes out.** The handler returns one result in two forms, each for a different reader. The `content` array carries text meant for the model. The `structuredContent` field carries the same data as JSON that conforms to the tool's output schema, so an application can use it directly. In this tool, `text` is the formatted forecast periods joined into one string, and `forecast` is the object with `latitude`, `longitude` and `periods`.